An IT lead wants the finance and marketing teams to have Claude inside their Google files without walking each person through setup.

As a Google Workspace super administrator, she can deploy Claude for Google Workspace centrally. This sidebar extension for Docs, Sheets, and Slides is in beta for Pro, Max, Ultra, Team, and Enterprise plans.

1. Open the Claude listing in the Google Workspace Marketplace while signed in as a super admin.
2. Click "Admin install," then "Continue."
3. Choose "Everyone at your organization" or "Certain groups or organizational units," and pick who gets Claude. The second option fits her two teams.
4. Review the data access and terms, tick the agreement box, and click "Finish."
5. Ask users to reload any open files.

Claude then appears under Extensions for those users, who install nothing themselves.